**Q: Reusing existing data for a new purpose: conflict or not under privacy-legal's use-case triage?**

It is a conflict when two things are true. The privacy policy says "we use data only for [purpose]", and the activity uses the data for a new purpose without fresh consent or a legitimate interest assessment. The use-case-triage skill, from the privacy-legal plugin in Anthropic's claude-for-legal repository, lists that among the common conflicts that Claude should catch when checking an activity against the policy.

A related item on the same list concerns user rights. If the policy specifies which rights users are offered, and the activity creates a new data category that the rights process wasn't built for, the skill treats that mismatch as a privacy policy conflict too.